A first-year student is stuck on an old exam problem at midnight, cannot find where last week's lecture covered the idea, and hates waiting in line for help during section. He hears his course has adopted a new tool and wonders what it does for him.

The tool is Pensive, an AI teaching assistant built on Claude. When instructors bring Pensive in as the course's official AI Teaching Assistant, students can get three things. They can work through past exams and assignments interactively with an AI tutor available 24/7. They get lecture note support, with answers that cite the course materials. They also get real-time assistance during classroom discussion sections. Pensive co-founder Yoonseok Yang said that with the AI tutor, students “get immediate help instead of waiting for their turn to ask questions of the TA.”